**Claude Tunnels API: paths for fetching one tunnel, listing them, and archiving one?**

Three endpoints handle those jobs:

```
GET  /v1/tunnels/{tunnel_id}
GET  /v1/tunnels
POST /v1/tunnels/{tunnel_id}/archive
```

The first is Get Tunnel, which takes a tunnel's ID in the path. The second is List Tunnels. The third is Archive Tunnel, and it uses POST on an `/archive` path under the tunnel's ID. Each of the three needs the `anthropic-beta: mcp-tunnels-2026-06-22` header, because they belong to the Tunnels API, which is in research preview and may change without a deprecation period.